App Attest covers apps on two platforms, iOS and macOS, and lets them call Claude straight from the device. Registering the app is part of using it. The app gets a short-lived access token for one workspace in a Claude Console organization, so nobody has to create, copy, or rotate a key. That access reaches Messages and token counting in the workspace.